**Organization ID alone, or more?**

*I figured pasting our Anthropic organization ID into the AWS KMS key policy would be enough to restrict our CMEK key to two Claude workspaces. Is it?*

No, limiting a customer-managed encryption key (CMEK) to specific workspaces takes two kinds of values. Your Anthropic organization ID replaces `<ORGANIZATION_UUID>`, and the compartment ID of every workspace that uses the key replaces `<COMPARTMENT_UUID>`. Both placeholders sit in the `Condition` block of the `AllowAnthropicCMEKCrypto` statement:

```json
"Condition": {
  "StringEquals": {
    "kms:EncryptionContext:anthropic:org_uuid": ["<ORGANIZATION_UUID>"]
  },
  "StringEqualsIfExists": {
    "kms:EncryptionContext:anthropic:compartment_uuid": ["<COMPARTMENT_UUID>"]
  }
}
```

With two workspaces, you need one organization ID and two compartment IDs. Each compartment ID appears on the Claude Console's Data retention page, and the Get Workspace endpoint returns it as `compartment_id`. If the key already protects data, the policy needs one more statement too.